"Always on" and "beta" describe one of the two APIs that support multiple tool calls per Claude response. No model restriction comes with it, since all models are covered, whether access is through Claude Models on Google Cloud (Anthropic managed), Claude Platform on AWS, or the Claude API itself. A developer on any of those platforms gets this permanently enabled, beta form of parallel tool use by building on Managed Agents.